Computer use in the Desktop app offers the same capability as computer use in the Claude Code CLI: Claude opens apps, clicks, types and sees the screen. The Desktop version adds a graphical settings page, where a toggle enables the feature. It runs on macOS and Windows, whereas the CLI version is macOS only and is enabled through `computer-use` in `/mcp`.